**A while ago I toggled Claude Tag by hand for one Slack channel. How do I make it follow the workspace setting again?**

There are two ways, both on that channel's page in the Claude Tag admin settings, and they work for any scope that has a parent. While the scope's enable switch is on, open `Advanced` and set `Claude Tag version` back to `Inherit`, which means using the parent scope's value. Or click the `Use inherited setting` link under the switch. In that same spot, a byline reading "Inherited: On" or "Inherited: Off" shows what the scope above is passing down, until you set the switch yourself.